**Hook types on `Setup` and `SessionStart`**

`Setup` and `SessionStart` accept fewer hook types than other Claude Code hook events. `Setup` supports `command` hooks, which run a shell command, and nothing else. `SessionStart` supports `command` hooks and `mcp_tool` hooks, which call an MCP tool. Of the five types Claude Code offers (`command`, `http`, `mcp_tool`, `prompt` and `agent`), neither event takes `http`, `prompt` or `agent`. This value works on both:

```json
"type": "command"
```